**`screenshot` and `zoom`: the driver sizes both images**

`screenshot` and `zoom` are the two tools that return an image in the computer toolset, a beta feature of Anthropic's Python and TypeScript SDKs for Claude's computer use tool. Your driver, the subclass that operates the desktop, produces those images. The SDK doesn't open, inspect or resize either one. Scale every capture inside the driver so that it fits the model's image limits. An image over those limits is rejected by the Claude API, and the rejection ends the run.